Finishing a contract, Daniel signs out of GitHub in his terminal with `gh auth logout`. Minutes later he notices that Claude, in the app he left open, can still list the client's pull requests.

This is expected behavior for the local GitHub connector in Claude Desktop on third-party inference when it uses the GitHub CLI sign-in, which applies in version 20.10192.0 or later when the admin's entry has no `clientId`. The connector is a copy of github-mcp-server that runs as a process on his device, and Claude Desktop reads the token from GitHub CLI when the connector starts. After `gh auth logout`, a connector that is already running keeps its access. To end it, Daniel either clicks **Disconnect** for the GitHub connector or quits Claude Desktop.